A platform engineer is writing a script to find Slack channels that override the company-wide Claude configuration. Her first draft treats any non-null value as the channel's own, and it breaks once she adds `include_inherited=true`, which makes `settings` hold what applies after higher levels are counted. The field she needs is `sources`. In Anthropic's beta API, the Claude Tag endpoints Get Slack Channel and Get Slack Workspace return `sources` with or without `include_inherited`, naming the settings level each value comes from:

```
GET /v1/organizations/claude_tag/slack_channels/{id}
GET /v1/organizations/claude_tag/slack_workspaces/{id}
```

For a channel, the way to tell its own value from an inherited one is to check the value's source, not whether the value is null.